**Commercial basis (supplier-quote-request skill)**

The commercial basis is the set of terms that a quote request tells every bid to assume: Incoterms (standard trade delivery terms) or freight basis, packaging, and payment terms. The bid-comparability reference of the supplier-quote-request skill in Claude for Manufacturing says that the buyer should state these instead of letting each supplier pick its own. Otherwise one bid comes in delivered and another ex-works, and the difference stays invisible until the invoice.